**I've been reading `usage.speed` on Claude responses while debugging. My manager now wants the whole company's fast mode bill. Same field, or something else?**

Use a different tool, because the two work at different scopes. The `speed` field in a response's `usage` object describes exactly one Claude API call: `"fast"` if it ran in fast mode (the premium-priced, higher output speed option requested with `speed: "fast"`), or `"standard"` if it didn't. That suits debugging, where you care about a particular request. Your manager's question covers the whole organization, and the Usage and Cost Analytics API is what tracks fast mode usage and costs at that level. Keep checking `usage.speed` for individual calls and turn to the Usage and Cost Analytics API for the company-wide picture.